**How to find out what fills a Claude agent's context (Python)**

To see where an agent's tokens go, walk its `messages` list and sort each piece of content by type. This is the method in the Claude Cookbook's context engineering notebook (March 20, 2026).

```python
import json

def _bucket_context(messages: list[dict]) -> dict[str, tuple[int, int]]:
    buckets: dict[str, list[int]] = {
        "File-read results": [],
        "Other tool results": [],
        "Agent reasoning text": [],
        "Tool-call records": [],
        "User/task prompts": [],
    }
    for msg in messages:
        content = msg.get("content")
        if isinstance(content, str):
            buckets["User/task prompts"].append(len(content))
        elif isinstance(content, list):
            for block in content:
                bt = block.get("type")
                if bt == "tool_result":
                    body = block.get("content", "")
                    body = body if isinstance(body, str) else json.dumps(body)
                    key = "File-read results" if len(body) > 5000 else "Other tool results"
                    buckets[key].append(len(body))
                elif bt == "text":
                    buckets["Agent reasoning text"].append(len(block.get("text", "")))
                elif bt == "tool_use":
                    buckets["Tool-call records"].append(len(json.dumps(block.get("input", {}))))
    return {k: (len(v), sum(v) // 4) for k, v in buckets.items() if v}
```

1. Classify by shape. A message whose `content` is a plain string counts as a user or task prompt. Inside list content, `tool_result` blocks are tool results, `text` blocks are agent reasoning, and `tool_use` blocks are tool-call records, sized by the JSON form of their `input`.
2. Split the tool results by length. After serializing any non-string body with `json.dumps`, treat bodies over 5,000 characters as file reads and the rest as other tool results. This is a heuristic.
3. Convert characters to tokens with integer division by 4, which gives only a rough estimate.
4. Multiply each estimate by `api_total / total_est`, where `api_total` is the context size that API usage reported and `total_est` is the sum of your estimates, so that the totals agree.

Applied to the notebook's baseline research agent, which had no context management, this breakdown attributed about 96.3% of the final 335,279 tokens to file-read results. Tool-call records took about 1.9%, agent reasoning text about 1.7%, and user/task prompts about 0.1%.